**Q: I group Claude Compliance API local sessions by the person's email, and some rows come back with no email. Are those anonymous sessions?**

They are not anonymous. The `user` object on a local session is the authenticated user at the time of the session. It is always set, and `user.id` is always populated. Only `user.email_address` can be null, which happens when the user's account has been deleted or when the user is no longer a member of an organization that your key may read.

Group by `user.id` so that every session has a key. A user with a resolved email looks like this:

```json
{
  "user": {
    "id": "user_01GpKpLmNoPqRsTuVwXyZaBc",
    "email_address": "engineer@example.com"
  }
}
```